**`void*` and `gcroot<T^>` in C++/CLI wrappers**

`void*` pointers and `gcroot<T^>` are two of the C++/CLI wrapper patterns listed in the Zoom plugin's `video-sdk/windows` skill. The skill presents these patterns as applicable to wrapping any native library for .NET, not only the Zoom Video SDK. A `void*` pointer hides native types from managed headers. `gcroot<T^>` prevents the garbage collector (GC) from collecting managed references that are held in native code.

```cpp
void*
gcroot<T^>
```